**What actually changed on Anthropic's servers in August 2024 that let browsers talk to the Claude API? I doubt a client flag alone did it.**

You're right that the flag was only part of it. On August 22, 2024, Anthropic added support for SDK usage in browsers by returning CORS (cross-origin resource sharing) headers in Claude API responses. Those response headers were the server-side mechanism behind browser support. The developer's part was to enable the feature by setting `dangerouslyAllowBrowser: true` when instantiating the SDK. Advice written before August 22, 2024 that says the SDK has no browser support describes the period before the API began sending the CORS headers.